Tseha (Tseha.io), a Claude marketplace product that delivers an organization's development standards to Claude, exposes nine tools:

```
get_component
get_component_updates
get_standards
get_style
get_style_tokens
list_components
list_packages
list_projects
search_components
```

Five of the names begin with `get_`, three begin with `list_` and one begins with `search_`. Tseha as a whole is read-only and scoped per project.